Four separate 400 errors show up in one week on a real-estate listing writer that uses the Claude API with thinking. Each traces back to a shortcut involving thinking blocks, the `content` entries that hold Claude's reasoning and its signature.

One script shortened the reasoning text and removed the middle of three consecutive blocks; editing, reordering or dropping part of a run of blocks is rejected. A "quote previous reply" button copied a thinking block into a `user` message, which is also a 400. A caching helper put `cache_control` on a thinking block, where it isn't allowed. A resume feature sent a request whose last item was a thinking block, and a request can't end with one.

The remedy is to keep each response's `content` intact as one assistant message, set `cache_control` on no thinking block, and end the request on something else.